# Code review: provisioning script for Claude Desktop on 3P

**Change under review:** a setup script that prepares new laptops without MDM for Claude Desktop's third-party inference mode by cloning an administrator's saved configuration.

```bash
cp -R "$ADMIN_COPY/configLibrary/" "$NEW_USER_DIR/"
```

**Verdict: changes requested.**

Please remove this line. Files from the `configLibrary/` directory should not be used to set up another device or user account, whether through a setup script like this one, a disk image, or a profile template. Where Claude Desktop can use the device's secure storage, it encrypts the API key in those files for the OS user account that saved it. On the new laptop, the app would display the banner **Claude can’t read your saved key** and would start no sessions until the user enters the key and restarts the app.

If the copied files come from an older install, note the difference: before Claude Desktop 4.4212.0, these files stored the key unencrypted.

**Suggested replacement:** in the in-app configuration window, export **JSON config** and send the file to each user. On their own device, the user does the following in the configuration window:

1. Opens the configuration picker at the top right.
2. Chooses **Import configuration…** and selects the file.
3. Clicks **Apply Changes**.
4. Clicks **Relaunch now**.

The exported JSON carries the API key in plain text, so it needs the same handling as the key. The same export also works as the Linux configuration file, as a bootstrap server's response body, and as a file to import into the Enterprise Admin Console.